An engineer at a film post-production house wants a yes-or-no answer before rollout: did the studio's signing authority really vouch for this server certificate, for this hostname? The certificate will serve an MCP tunnel in Claude Enterprise that gives Claude access to the shot tracking server.

The trust check answers it. With OpenSSL 3, run this where `ca.crt`, `tls.crt` and `tls.key` are kept, replacing `docs.abc123.tunnel.anthropic.com` with one of your routes' hostnames:

```bash
openssl verify -CAfile ca.crt -no-CApath -no-CAstore -x509_strict -purpose sslserver \
  -auth_level 2 -verify_hostname docs.abc123.tunnel.anthropic.com tls.crt
```

Trust passes when the command prints `tls.crt: OK`. The command compares only local files, so an Owner still confirms that the certificate authority (CA) is active on the tunnel, unless it was added earlier in the same task. The hostname and key checks must pass as well before deployment.